### One user profile for the whole app: API or Console?

*We want a single approved profile covering our entire application. I'd normally reach for the Admin API. Is that fine here?*

Use the Claude Console. It can request Anthropic's approval of a user profile for your whole application, so a company that needs this approval creates its Enterprise Frontier Safeguards (EFS) workspace there and not with the Admin API.

During **Create workspace**, the page may ask a question about your end users. Answer it with the test for promptable and non-promptable offerings. If your answer is **No**, either pick a user profile for your whole application or let setup create one, which sends your answer to Anthropic.

The Admin API route is for companies that don't need this approval.